**Making room to put recent messages back**

Preserving the newest turns exactly requires a gap between the summary and Claude's reply, during which the application places those turns after the `compaction` block. Before trimming anything, an application with async tools asks two questions. Was a tool call still running at the block? Does any kept message carry a `tool_result` answering a call from earlier than the kept messages? A yes to either means the original list stays. In threshold compaction, a Messages API beta (`compact-2026-01-12`), the gap comes from `pause_after_compaction`.

```python
context_management={
    "edits": [{"type": "compact_20260112", "pause_after_compaction": True}]
}
```